The Claude Team plan for scientists is built for academic and non-profit research groups, and it isn't the right fit for a for-profit company, a contract research organization, or an industry R&D team. Those organizations should look at the standard Claude Team and Enterprise plans instead. The pricing page at claude.com/pricing compares the plans.